# Decision guide: two variables that affect the Claude Code auto mode classifier

The classifier is the model that reviews Claude's actions in Claude Code auto mode. Two environment variables can change which model that is, and they follow different rules.

**To name the classifier directly, use `CLAUDE_CODE_AUTO_MODE_MODEL`.** It requires Claude Code v2.1.302 or later and takes a full model ID, including a cloud provider's own full IDs. To select Claude Sonnet 4.6, put this in `~/.claude/settings.json`:

```json
{ "env": { "CLAUDE_CODE_AUTO_MODE_MODEL": "claude-sonnet-4-6" } }
```

**If you have `ANTHROPIC_DEFAULT_SONNET_MODEL` set, it can change the default classifier.** The usual default is Claude Sonnet 5. Among the sessions that can differ, the first match in this order applies: a session with an Anthropic-configured classifier model uses that model (see the debug log for which), a session on Claude Sonnet 4.6 uses Sonnet 4.6, and a session with `ANTHROPIC_DEFAULT_SONNET_MODEL` set uses the model in that variable. A Sonnet 4.6 session therefore gets a Sonnet 4.6 default classifier even when the variable names something else.

**Each variable has its own cutoff for newer models:**

| Variable | Models not used as classifier | What runs instead |
| - | - | - |
| `ANTHROPIC_DEFAULT_SONNET_MODEL` | Sonnet 5.5 or later, Opus 5.5 or later | Sonnet 5 |
| `CLAUDE_CODE_AUTO_MODE_MODEL` | Sonnet 5.5 or later, Opus 5 or later | The default classifier model |

The Opus cutoff is 5.5 in the first row and 5 in the second. If you put Claude Opus 5 in `CLAUDE_CODE_AUTO_MODE_MODEL`, Claude Code doesn't accept it, and you need to set another model.